**Q: Checking my reading of the Canopy spec: Epics list their linked issues, but the other issue types get sub-tasks instead?**

That matches the Canopy build plan (`prompts/canopy/BUILD_PLAN.md` in Anthropic's archived repository anthropics/riv2025-long-horizon-coding-agent-demo). In the issue detail panel, an Epic shows a child issues section containing its linked stories, tasks and bugs, a progress bar reading X of Y done, and a "Link issue" button. Stories, Tasks and Bugs show a sub-tasks section: an inline list of sub-tasks, each with a checkbox to complete it, plus an "Add sub-task" input and a progress indicator.